The senior developer on a payroll software team spends his mornings reading proposed changes and his afternoons chasing authors to act on his comments or repair broken builds. He wants a first look done before he arrives and the follow-up handled after he leaves notes. "Review that follows through" is the capability of Cosmos by Harness aimed at both chores. Cosmos by Harness is a software factory platform with agents powered by Claude, and its Claude Marketplace listing says that every pull request gets a substantive first-pass review. The follow-through has two triggers: a reviewer leaves a comment, or a check fails. In either case an agent makes the fix, and it does so on the same pull request, where the developer left his comment.